**The dispatcher log message `failed to convert object version`**

`failed to convert object version` appears in the dispatcher's log on a self-hosted Claude Managed Agents cluster that reached GKE 1.37.2-gke.1325000 before finishing the move to Agent Sandbox `v1beta1`. While a resource type still records `v1alpha1`, no sandbox starts or resumes. Patch each CRD's stored versions, list the API versions until only `v1beta1` appears, and follow the fix for that result. The patch could make every object of a type unreadable, so ask Google Cloud support first unless every object was already patched on 1.36.3-gke.1767000 or a later 1.36 version.

```bash
kubectl patch crd sandboxes.agents.x-k8s.io --subresource=status \
  --type=merge -p '{"status":{"storedVersions":["v1beta1"]}}'
kubectl patch crd sandboxclaims.extensions.agents.x-k8s.io --subresource=status \
  --type=merge -p '{"status":{"storedVersions":["v1beta1"]}}'
kubectl patch crd sandboxtemplates.extensions.agents.x-k8s.io --subresource=status \
  --type=merge -p '{"status":{"storedVersions":["v1beta1"]}}'
kubectl patch crd sandboxwarmpools.extensions.agents.x-k8s.io --subresource=status \
  --type=merge -p '{"status":{"storedVersions":["v1beta1"]}}'
```